### `"result": "deny"` in a `user.tool_confirmation`

`"deny"` is the `result` value that rejects a Claude Managed Agents tool call waiting for approval. For a custom tool call whose `evaluated_permission` is `"ask"`, this confirmation is the only event that the client sends. The tool stays unexecuted, and no `user.custom_tool_result` follows. It is also the right answer when nobody is watching the run. In Python, with `event` being the `agent.custom_tool_use` event:

```python
client.beta.sessions.events.send(
    session.id,
    events=[{"type": "user.tool_confirmation", "tool_use_id": event.id, "result": "deny"}],
)
```